**Q: My team is trying out Fable and Mythos, with Haiku for the small jobs. Will on-demand tool loading carry over to those?**

Yes, all three families have models listed as supporting the tool search tool, Claude Platform's way of searching a tool catalog and loading only what's needed. For Fable, the IDs are `claude-fable-5-2`, `claude-fable-5-1` and `claude-fable-5`. Mythos has four: `claude-mythos-5-2`, `claude-mythos-5-1`, `claude-mythos-5` and `claude-mythos-preview`. The Haiku entries are `claude-haiku-5-5` and `claude-haiku-4-5-20251001`, the second with a date suffix. That makes nine IDs across the three families, in addition to the supported Opus and Sonnet models. Compare the exact string in your `model` parameter against these.